**Q: I assume connecting Claude to OpenText delivery products through OpenText SDP means running a small proxy on my machine. Is that right?**

No. According to its Claude marketplace listing, OpenText SDP is embedded directly inside the product, with "no local proxy or additional process required." The listing presents it as the official Model Context Protocol (MCP) server for OpenText delivery products, meaning the component that connects AI assistants to work items and delivery data. Because the server is part of the OpenText product itself, you have no separate process to run alongside it. It does have to be enabled, and the access that the listing describes applies once that has been done.